A browser extension was the first idea at a subtitling studio: intercept what translators type to Claude and check it against house rules. It would miss the desktop app, the mobile apps and the CLI.

The studio has a Claude Enterprise organization, so Inference hooks fit. They act inline and run on Anthropic's servers, with nothing to install on user devices. Before inference runs, Anthropic sends an HTTPS `POST` to the studio's AI security server, the service that holds its rules, and waits for a verdict within the configured timeout, 5 seconds by default. On `allow`, inference proceeds; on `deny`, the user sees a blocked-by-policy message. Each governed request, meaning an inference request behind a user's conversation or session, gets this real-time decision, and so does each covered file. File checks are in beta and cover only some claude.ai uploads. A verdict can't rewrite or redact a prompt.